A credential that reached the server container yesterday can go missing after you move self-hosted Claude Managed Agents to a newer release on Docker Compose. The container receives only the variables in the `cma-server` service's `environment:` list, and credential files arrive through mount lines such as `- ./gcp-key.json:/etc/cma-server/gcp-key.json:ro` in `x-server-mounts`. Both lists live in `docker-compose.yml`, the file that an upgrade swaps out. Add your names and mount lines to the new copy first, and start its stack only after that.